**Q: In the Python sample for Claude Managed Agents, `Anthropic()` gets no arguments. If I use an API key, how does the client find it?**

It reads an environment variable. Create a Claude API key, then export it:

```bash
export ANTHROPIC_API_KEY="sk-ant-..."
```

The Claude SDK reads `ANTHROPIC_API_KEY` automatically, which is why this Python code for the Managed Agents beta needs no key argument:

```python
from anthropic import Anthropic

client = Anthropic()
```

Anthropic's `ant` CLI reads the same variable automatically. Two limits apply. The export lasts only for the current shell session, so a new terminal will not have it. Setting the key also does not give you the CLI, which you still have to install before running any CLI examples.